`h2`, `h3` and `phase_header` are the heading blocks in `lesson.json`, the file from which the `k12-lesson-plan-creation` skill (anthropics/k12-teacher-skills) makes a lesson's documents. `h2` marks a sub-section inside a section. `h3` is a title above one block, such as a table, a list group or the look-fors. `phase_header` heads each phase of the lesson sequence and renders as h2 with minutes. The `minutes` across all phase headers should sum to `shared.duration`, the lesson length recorded in the file's `shared` registry.

```
{type: h2|h3, text}
{type: phase_header, name, minutes}
```